**Q: Prompt evaluation sounds like a lot of overhead. When is it worth the effort for a Claude application?**

It is worth it when you need reliable, production-ready prompts that work consistently across diverse user inputs. Prompt evaluation, meaning automated testing that scores how well a prompt performs, does demand more time and resources upfront than trying the prompt by hand. That investment pays off once dependability matters.

Consider an application that many different people will use, each phrasing requests in their own way. You cannot foresee all of those interactions, and a prompt that passed a few of your own tests might fail on them. Evaluation gives you measured evidence of how the Claude prompt copes with varied inputs.